**Q: How do I narrow down a 400 from the Safety Cases API? I don't know whether to blame my headers or our storage.**

Start by seeing how far the failure spreads. When all of your Safety Cases API requests return 400, two things need confirming: the Compliance API is turned on, and each request carries the `anthropic-version` header.

When the 400 comes from a message read, which is a request to read a flagged message, inspect `error.details.error_code` in the response. `cmek_key_disabled` means your customer-managed key refused the read, `storage_bucket_unreadable` means your bucket refused it, and `customer_storage_refusal_unattributed` means one of the two did and Anthropic can't tell which. Fix that cause and try again, then contact your Anthropic account team if the error continues.